Connecting Claude or another application to the S&P Global LLM-ready API is done via that API's MCP server, following the steps at docs.kensho.com/llmreadyapi/mcp/third-party/claude. A subscription to this API is one of two ways to get the required data access; a Capital IQ Pro subscription is the other. Both options are listed under How to Use in the README of the S&P Global Plugin, whose skills need S&P Global data to work with.